Hobbyists using a 3D-printing helper on Claude Opus 5 start a test print, return fifteen minutes later, and complain that the next reply lags behind the earlier ones.

The 1-hour duration of prompt caching addresses this. The prompt cache holds the conversation's repeated prefix, and a request that finds it still stored runs against a "warm" cache. A 5-minute entry would be gone after a fifteen-minute break, while a 1-hour entry is still there.

In Anthropic's August 2026 triage measurements on Claude Sonnet 5 and Claude Opus 5, the turn after a pause kept its warm-cache latency on the 1-hour setting. That result was reported for those two models. On both, the 1-hour duration is also the setting to use in place of keep-alive requests (extra calls that refresh the 5-minute cache), which cost more when 6 minutes or more preceded every turn.